# Troubleshooting a Zoom Meeting SDK bot on Linux

The diagnoses below come from the `meeting-sdk/linux` skill in the partner-built Zoom plugin (Anthropic's knowledge-work-plugins repository). They are ordered roughly by when a failure appears in the life of a headless bot.

**The build fails with XCB errors.** X11 libraries are missing. Install the libxcb packages.

**The process segfaults while authenticating.** The cause is a mismatch in OpenSSL versions, and installing libssl1.1 resolves it.

**The join hangs and no callback arrives.** SDK callbacks run through the GLib event loop, and without a running main loop they never fire, so the join waits indefinitely. Add the loop; `g_main_loop_run` blocks until quit.

```cpp
#include <glib.h>

GMainLoop* loop = g_main_loop_new(NULL, FALSE);
g_main_loop_run(loop);
```

Periodic tasks can be attached with `g_timeout_add_seconds`.

**Raw recording is denied.** The bot has no permission. It can gain it by being host or co-host, by having the host grant recording permission, by passing a `recording_token` fetched through the Zoom REST API operation `meetingLocalRecordingJoinToken`, or by joining with an OBF token in `app_privilege_token`.

**There is no audio in Docker.** The PulseAudio configuration is absent. Raw audio needs PulseAudio and a config file even on a headless machine, and the fix is to create `~/.config/zoomus.conf`:

```bash
mkdir -p ~/.config
cat > ~/.config/zoomus.conf << EOF
[General]
system.audio.type=default
EOF
```